The analytics table of a farmers' market assistant has a column for why each reply ended, and every row reads `null`. The logger copies that value from the first event of each streamed Messages API response.

In `message_start`, `stop_reason` is `null`, because the message has only begun. The real value comes in the `message_delta` event shortly before `message_stop`. When Claude Opus 5 called a `get_weather` tool, that event looked like this:

```sse
event: message_delta
data: {"type":"message_delta","delta":{"stop_reason":"tool_use","stop_sequence":null},"usage":{"output_tokens":89}}
```

When Claude Opus 5.6 thought and then answered in text, `message_delta` carried `end_turn`.

The logger should read `delta.stop_reason` from `message_delta`. The same value should gate tool execution: run tool calls only when the stop reason is `tool_use`.